Anthropic has no way to bring back encrypted data once the customer-held key protecting it has been deleted. An organization that deletes such a key from its cloud key service can't turn to Anthropic to restore the stored Claude data encrypted with it. Accepting this outcome is part of adopting customer-managed encryption keys (CMEK), under which certain data at rest is encrypted with the customer's key.